Reviewing a one-pager that a colleague shared with him in Claude Design, Wen spots a headline that isn't approved wording. He would rather point at the spot and have it fixed than describe its location in a long message.

A comment for Claude does this:

1. Click **Comment**.
2. Click the part of the design in question, here the headline.
3. Write what should change.
4. Make sure **Send to Claude** is checked, and post the comment.

If Claude doesn't respond to the comment, the fallback is to paste it into the chat where the design was made. Wen can take part at all only because the design was shared with him, since other people can't open a Claude Design design until its creator shares it.